**Decision Guide: Window Polling or Cursors for the Compliance API Activity Feed**

The Activity Feed of the Claude Compliance API can be consumed in two ways. Window polling queries fixed time ranges bounded by `created_at.gte` and `created_at.lt`. Cursor-driven incremental reading stores a cursor from each run and passes it on the following request. Data quality does not settle the choice, since both deliver the same `Activity` objects. The questions below concern your pipeline instead.

**Signs that window polling fits**

- The job runs on a fixed schedule.
- You prefer stateless workers.
- Replaying a window, or letting two windows overlap, is something the pipeline can tolerate.

**Signs that cursor-driven reads fit**

- You want the shortest possible delay between an activity happening and your pipeline ingesting it.
- You want to avoid fetching pages that were already drained.
- You have durable storage in which a cursor can survive from one run to the next.

**What neither pattern changes**

A page holds at most 5,000 activities, because that is the ceiling for `limit`. Cursor values are opaque strings: a client stores them and sends them back, and it must not parse them.

The rate limit is also the same for both. A parent organization gets 600 requests per minute, and that single allowance is shared by all of its keys, all of its linked organizations, and all `/v1/compliance/*` endpoints. Issuing a second key for a faster cursor reader therefore adds no capacity. If the integration also retrieves session transcripts, note that the remote session endpoints have an additional request budget on top of the shared limit, while the local session endpoints do not.